Some organization members can be missing from a Claude apps gateway's list of resolved caps and spend, and this is expected. The gateway can't enumerate everyone in the organization, so a request that names nobody returns only the principals who already have spend on record. This limit applies whenever `GET /v1/organizations/spend_limits/effective` is called without the filter that names principals by their OpenID Connect `sub`, which is the `user_ids[]` parameter.